**Proving that a late addition arrived**

Hana tests a TypeScript agent that picks up an extra folder of capabilities partway through a session. Her check so far has been to chat with the agent and guess from its replies whether the folder was attached. She wants a definite answer for her test log.

In the TypeScript Claude Agent SDK, v0.3.301 or later, the call that adds a plugin also reports the session's plugins. Here `q` is the `Query` object that `query()` returned, and the `addPlugins` path is absolute:

```typescript
const result = await q.reloadPlugins({
  addPlugins: [{ type: "local", path: "/home/user/plugins/another-plugin" }]
});

console.log(result.plugins.map((plugin) => plugin.path));
```

After `reloadPlugins()` returns, the last line prints the path of every plugin in the session. If the new plugin loaded, the list includes `/home/user/plugins/another-plugin`. Hana watches for two signs of a loading problem: the path is missing from the list, or `reloadPlugins()` rejects.